Re-explaining a research project to Claude, keeping up with new papers and judging whether a new model is an improvement each have a matching thing a scientist can build. A workspace holding the research context handles the first, an agent that delivers a weekly report on the field's new papers handles the second, and a test of five tasks, called a benchmark, handles the third. Learners construct all three in AI Fluency for Scientists (beta) on Claude Academy.